**Design note: explicit and validated configuration in Claude Code**

Several changes in Claude Code 2.1.229 (August 12, 2026) and 2.1.232 (August 13, 2026) tightened how configuration is accepted. They are grouped here by component.

**Gateway matching rules.** An empty entry in `managed.policies[].match.groups` or `admin.admin_groups`, or a malformed `email_domain`, once silently matched no one or granted admin access. Version 2.1.232 turned these into boot failures for the Claude apps gateway. An `email_domain` value counts as malformed when it is empty or holds `@`, whitespace or commas.

**Gateway Desktop settings.** The `desktop:` overlay grew in 2.1.232 from 11 hand-listed keys to every released Desktop setting. The wider range came with validation at boot against Desktop's own schema, where an unknown or invalid key stops the boot.

**Sandbox network lists.** Version 2.1.229 bracketed IPv6 literals in network domain lists, as in `[::1]:443`. A spelling that is ambiguous is enforced fail-closed and flagged by `/doctor`.

**Sandbox binaries.** Project settings lost the ability to override the sandbox's ripgrep binary in 2.1.232, when `sandbox.ripgrep` became honored only from user, managed and `--settings` settings. Server-managed overrides of `sandbox.bwrapPath`, `sandbox.socatPath` and `sandbox.ripgrep` began requiring approval in the managed settings approval dialog.

**Self-hosted runner.** Windows has no default checkout directory, and 2.1.229 made runner startup there require an explicit `--base-dir`. That release also added server-supplied Claude Code hook support for self-hosted runner sessions, matching managed-environment behavior.